A population-statistics assistant browses government data portals and then crunches numbers with its own `compute_average` tool. Its developer labels every reply with `"toolset_name": "browser_toolset_20260801"`, reasoning that the type string identifies the toolset. The Claude API returns `invalid_request_error`, and there are two separate mistakes.

For the browser use tool, a result that answers a member call such as `left_click` needs exactly `"toolset_name": "browser"`; another value, or no field, is invalid. A result for a non-member call must not have the field at all.

```json
[
  {
    "type": "tool_result",
    "tool_use_id": "toolu_01EgTXj1FjE2FCTt2zNFWLao",
    "toolset_name": "browser",
    "content": [{ "type": "text", "text": "Clicked element ref_5." }]
  },
  {
    "type": "tool_result",
    "tool_use_id": "toolu_013h2Q55HcNwVyapSpy2s5ZG",
    "content": [{ "type": "text", "text": "Average: 41.7" }]
  }
]
```

The first block answers the click and the second answers `compute_average`. Member results with `is_error: true` echo the field too.